**Worked example: a low signup rate and four skills from Email List Growth - Automations.app**

Suppose a newsletter writer sees few site visitors subscribing and has added the Email List Growth - Automations.app plugin from the Claude marketplace. One possible path runs through four of the plugin's skills, each used for the purpose its listing describes.

**Diagnosis.** The writer starts with `email-list-growth-audit`, which is intended for low signup rates or for building a growth plan. It audits a website URL or a signup funnel and prioritizes list growth across popups, forms, landing pages, social and offline channels.

**An offer.** The writer decides that visitors need a reason to subscribe and turns to `ebook-lead-magnet-builder`. A lead magnet is a resource given in return for a signup. This skill chooses and drafts one, with options such as an ebook, checklist, template, calculator, swipe file or mini email course, and it plans both signup and delivery. In this example the result is a checklist.

**A page for the offer.** Next comes `email-signup-landing-pages`, which drafts signup pages for a newsletter, waitlist, resource, course or campaign. The checklist counts as a resource, and the draft includes copy, layout, a thank-you page and measurement.

**Evidence.** Finally, the writer uses `email-signup-testing-and-attribution` to measure list growth and run a signup A/B test, meaning a comparison of two versions. The skill works with confirmed opt-ins, attribution, subscriber quality, cost and downstream outcomes.